Amazon Bedrock (the offering distinct from bedrock-runtime) ties with Microsoft Foundry hosted on Azure for the smallest extended thinking coverage among Claude platforms. Each lists Claude Haiku 4.5 as available through the Messages API and nothing more. Claude Opus 4.5, Claude Opus 4.6, Claude Sonnet 4.6 and Claude Mythos Preview do not appear for the feature on either one. Extended thinking is the legacy setting in which a request supplies `budget_tokens` so that Claude reasons against that budget before it answers.